It is the last day of the month, and Grace, who leads a small accounting team, needs to see which closing steps remain, who holds each one and whether one should go to a colleague. Her team's closing routine is kept in Process Street.

Six task tools in the Process Street integration for Claude relate to her question: `listTasks`, `getTask`, `assignTask`, `listTaskAssignees`, `listTasksByWorkflowRun` and `listWorkflowTasksByWorkflow`. The last two names are easy to confuse. One lists by workflow run and the other by workflow, so `listTasksByWorkflowRun` is the name that fits this month's close. `listTaskAssignees` fits the question of who holds a step, and `assignTask` fits handing one out. The integration's Claude marketplace listing also says that users can check task status and complete tasks.